**What still runs without aligned clocks**

Unalignable clocks stop only part of a root-cause investigation. Correlation across the data sources is refused, while any analysis that is not time-dependent goes ahead. The output then separates the two, so that a reader can tell the refused correlation from the conclusions that survive anyway. This handling is specified for step 4 of `inspection-to-capa`, the quality chain in Claude for Manufacturing, a plugin from Anthropic. Step 4 verifies clocks first, before any correlating.